**The `ant` CLI answered my prompt, so my Amazon Bedrock setup for Claude must be right. Correct?**

A reply doesn't prove that it came through Bedrock. `ANTHROPIC_API_KEY`, `ANTHROPIC_AUTH_TOKEN`, an `ant` profile (`--profile` or `ANTHROPIC_PROFILE`), Workload Identity Federation variables and other cloud platforms' settings all take precedence over the Bedrock region, and any of them can send the request elsewhere.

Ask the CLI directly, and give it the same region setting that your real command uses:

```bash
ANTHROPIC_BEDROCK_REGION=us-west-2 ant auth status
```

Find the row labeled `Bedrock` and confirm that it's marked `(active)`. If the mark is missing, unset the overriding settings listed above and run the check again. Region-based routing to `bedrock-runtime` applies to the latest version of `ant`.